# Timeline of a breakout session in the Zoom Windows Meeting SDK

A breakout session in the Zoom Windows Meeting SDK passes from the Creator role (`IBOCreator`) to the Admin role (`IBOAdmin`). The order below follows the breakout rooms example in the Zoom plugin from Anthropic's knowledge-work-plugins repository, where "BO" abbreviates breakout room.

**Stage 1: the rooms are created.** According to the example, the host is given the Creator role. `CreateBO` makes one named room, and `CreateGroupBO` makes several at once from an `IList<const zchar_t*>*` of names. Each reports success as a bool.

```cpp
bool success = creator->CreateBO(L"Discussion Room 1");
success = creator->CreateGroupBO(roomNames);
```

**Stage 2: the settings are applied.** The Creator fills in a `BOOption` struct and submits it with `creator->SetBOOption(option)`. The bool result shows whether the call succeeded.

**Stage 3: the rooms start.** Once rooms exist, the Admin role manages them. The example asks `CanStartBO()` first and calls `StartBO()` only when the answer is true. On a false answer, its message advises checking that rooms are created and users are assigned.

```cpp
if (!admin->CanStartBO()) {
    std::cerr << "[BO] Cannot start BOs - check if rooms are created and users assigned" << std::endl;
    return;
}
bool success = admin->StartBO();
```

An error in starting the rooms reaches the `IBOAdminEvent` listener through `onStartBOError(BOControllerError errCode)`.

**Stage 4: the timer counts down.** The same listener receives `onBOEndTimerUpdated(int remaining, bool isTimesUpNotice)`, in which `remaining` is the number of seconds left on the breakout timer.

**Stage 5: the rooms stop.** The Admin ends the session with `admin->StopBO()`.